**Q: New engineers keep pinging us with "where is X documented" and "who owns Y." Is there a Claude guide for building something that answers these?**

Yes. Claude Academy has a use case called "Build an 'Ask the Company' agent," an engineering walkthrough of about 10 minutes that uses Claude Cowork. You end up with an internal agent that gives engineers plain-English answers drawn from the company wiki, the codebase and the data warehouse, and it cites the source for each answer.

The walkthrough connects Confluence, GitHub and optionally Snowflake, points Claude at a folder of reference files, tests a few real questions, and then saves the result as a skill called /ask-the-company that other engineers can use.